**What exactly does `httpx2.alias_httpx()` do? I came across it while moving an app to `anthropic` Python SDK 1.x.**

It redirects two imports for the entire process. After the call, `import httpx` gives you `httpx2` and `import httpcore` gives you `httpcore2`. SDK 1.x is built on `httpx2`, the maintained fork of `httpx`, so the alias is an alternative to changing imports module by module: no other `httpx` import needs editing.

```python
# the very first lines of the application's entry point
import httpx2

httpx2.alias_httpx()
```

Two rules are strict. First, the call must run before anything imports `httpx` or `httpcore`; otherwise it raises `RuntimeError`. Second, it is meant for applications only. Never add it to a library's import path on behalf of that library's users. A library edits its imports instead.